Cloud sessions in Claude Code Desktop, the Code tab of the Claude desktop app, continue even if you close the app. There are two ways to use the cloud. Long-running work can be sent there, or a session you already started can be moved there if the task takes longer than expected. Claude Code Desktop is available on Pro, Max, Ultra, Team, and Enterprise subscriptions.